`"impossible": true` is a response field for Claude Code prompt-based hooks (`type: "prompt"`, where a Claude model returns a JSON decision) on the `Stop` and `SubagentStop` events. Normally, `"ok": false` on these events feeds the `reason` back to Claude so it keeps working. When the same response also sets `"impossible": true`, it marks the condition as one that can never be satisfied, so Claude Code allows the stop and the turn ends.

```json
{"ok": false, "reason": "...", "impossible": true}
```